`EvaluatedPermission` is the property of a streamed event that holds a tool call's permission in the C# SDK for Claude Managed Agents (beta). Read it as `e.EvaluatedPermission?.Raw()`, which returns a nullable string with values such as `"allow"`, `"ask"` or `"deny"`. The event `e` comes from `await foreach` over `stream.Enumerate()`, and the type of `e.Value` identifies which event it is.

```csharp
await foreach (var e in stream.Enumerate())
{
    string? permission = e.EvaluatedPermission?.Raw();
    switch (e.Value)
    {
        case BetaManagedAgentsAgentToolUseEvent call when permission == "ask":
            Console.WriteLine($"{call.Name} is waiting for approval");
            break;
    }
}
```